**Our CI bot posts `terraform plan` output as a PR comment. Who can read our config from that?**

*We manage Claude Platform resources with the Anthropic Terraform provider (beta), and plenty of people browse those pull requests.*

Anyone who can see the comment can read the values in it. Plan output shows the same values that Terraform records in state, its file of managed resources, and state keeps everything you configure in plain text. Pull-request comments and CI logs carry those values too.

You can mark a value as sensitive, which hides it from plan output and therefore from the comment. Terraform still writes it to state, though. Only write-only arguments, such as a vault credential's `token_wo`, stay out of both state and plans.